**Q: I half remember that the 2026 versions of Claude's web fetch tool are left out of some retention arrangements. Which ones, by name?**

There are two: Legacy ZDR and EFS ZDR, where ZDR stands for zero data retention. Web fetch versions from `web_fetch_20260209` onward are not eligible for either arrangement by default. That range covers `web_fetch_20260209`, `web_fetch_20260309` and `web_fetch_20260318`.

Dynamic filtering is the cause. Those versions use it, which means that Claude can write and run code to keep only the relevant parts of fetched content before it reaches the context window. To turn it off, set `"allowed_callers": ["direct"]` on the tool. Apart from this default exclusion, the web fetch tool is ZDR eligible, and restrictions apply to Covered Models.